Half of the activity log is missing in a property-listing assistant. File edits show up, but lookups against the agency's listings server, which is connected over MCP (Model Context Protocol), never do.

The handler listens for only one of two event families in Claude Managed Agents. Built-in tools, meaning those in `agent_toolset_20260401`, are reported by `agent.tool_use`, with the outcome in `agent.tool_result`. MCP tools have their own pair: `agent.mcp_tool_use` for the call and `agent.mcp_tool_result` for what came back. A complete log subscribes to all four.

Both call events also record the permission verdict. `agent.tool_use` and `agent.mcp_tool_use` each carry `evaluated_permission`, whose value is `allow`, `ask` or `deny`, so the log can show it next to the call. They usually carry `evaluation` too, but not always, so the handler should cope with that field being absent.